**ralph-loop as a settings example**

The ralph-loop plugin is one of the real-world examples cited by the plugin-settings skill, part of the plugin-dev toolkit in anthropics/claude-plugins-official. It stores its loop state in `.claude/ralph-loop.local.md`. The YAML frontmatter carries three fields, `iteration`, `max_iterations` and `completion_promise`, and the markdown body below it holds the task prompt. The skill shows this sample file:

```markdown
---
iteration: 1
max_iterations: 10
completion_promise: "All tests passing and build successful"
---

Fix all the linting errors in the project.
Make sure tests pass after each fix.
```